**The compatibility affordance of `managed-agents-2026-04-01`**

`managed-agents-2026-04-01` is a Managed Agents beta header value. A request that sends it without `files-api-2025-04-14` gets the stable Files API shapes, with a single exception on `GET /v1/files`:

```
anthropic-beta: managed-agents-2026-04-01
```

The list endpoint still accepts the `before_id` and `after_id` cursors, which can't be combined with `page` or `ids[]`. Its response adds `has_more`, `first_id` and `last_id` alongside `next_page`. Later Managed Agents beta versions receive the plain shape.